A publishing group runs its comics imprint and its cookbook imprint as separate Anthropic organizations, but central IT gives them a single AWS account. The comics side needs two buckets for Claude safety data and the cookbook side needs one. Can all three sit together?

They can. These are customer-owned buckets for Enterprise Frontier Safeguards (EFS), the beta that gives eligible organizations Zero Data Retention with Claude. One AWS account can hold more than one connected bucket, and several Anthropic organizations can share the account, under two conditions:

- Every bucket needs its own CloudFormation stack or its own Terraform folder, so this layout takes three stacks or three folders.
- Each organization needs a bucket of its own with its own KMS key, so comics and cookbooks can't share either one.

Using a bucket ties it to one organization, which makes it worth labeling each bucket by imprint from the start.